# Lab protocol: picking an effort level for Claude Opus 5.6

**Purpose.** Find a replacement for a thinking budget when a Python Messages API workload leaves Claude Opus 4.6, 4.5 or 4.1. A setting such as `thinking={"type": "enabled", "budget_tokens": 10000}` cannot serve as the baseline on Claude Opus 5.6, which answers it with this 400 error:

```text
"thinking.type.enabled" is not supported for this model. Use "thinking.type.adaptive" and "output_config.effort" to control thinking behavior.
```

**Method.** Do not compute a level from the old `budget_tokens` number. Collect tasks that represent your workload, begin at `medium`, and run the remaining levels for comparison:

```python
for level in ["medium", "low", "high", "xhigh", "max"]:
    response = client.messages.create(
        model="claude-opus-5-6",
        max_tokens=16000,
        thinking={"type": "adaptive"},
        output_config={"effort": level},
        messages=[{"role": "user", "content": "..."}],
    )
```

**Control the output limit.** On Claude Opus 5.6, `max_tokens` covers thinking tokens as well as the visible answer. Set it with room for both. Teams that include a workload from Claude Sonnet 5.5's `between_tools` mode in the trial should lift its limit too, for example from 4096 to 16000. The parameter is `maxTokens` in Java and PHP, and `MaxTokens` in C# and Go.

**Account for cost correctly.** The length of the visible reply understates spending. Claude Opus 5.6 bills thinking tokens as output tokens even when the response omits their text, which it does by default.

**Decide.** Compare answer quality with cost at each level on your own tasks. If thinking costs more than the task justifies, move down a level, because effort is the control for using fewer thinking tokens.